**Q: I assume I need to memorize a slash command for each Common Room plugin skill?**

No. The skills in the Common Room plugin for Claude are triggered conversationally: you describe what you want, and Claude loads the right skill automatically. Asking "which of our champions changed jobs" brings up `watchlist`, and "prep me for a 1:1 with [rep]" brings up `manager-report`.

There are ten skills in total: `account-research`, `contact-research`, `call-prep`, `compose-outreach`, `prospect`, `watchlist`, `contact-actions`, `manager-report`, `roi-attribution` and `weekly-prep-brief`. The plugin does include slash commands, but only two, `/generate-account-plan` and `/weekly-brief`, which are meant for complex workflows that benefit from explicit invocation.